**An empty Message object at the top of a Claude stream**

A developer inspecting the first event of a streamed Claude API response could find a Message object with no content in it. That emptiness was expected: the Claude Cookbook's retrieval augmented generation guide (July 2, 2024, covering older Claude 3 models) recorded that the stream opened with exactly such an object, ahead of any content block events. The event that held this empty Message object was named `message_start`.